**Do I have to repeat our company-wide style rules in every channel's Claude Tag instructions?**

You don't, because instructions accumulate. Claude Tag takes the `instructions` text from each level and joins it, starting with the broadest: the organization's Slack defaults, then the workspace, then the channel, with a blank line separating them. Claude reads this standing guidance in every session.

If the Slack defaults say "Keep answers short." and the channel says "This channel handles billing questions.", the combined text is:

```text
Keep answers short.

This channel handles billing questions.
```

Write only the channel-specific part at the channel level. Channel text adds to the broader text and doesn't replace it. The channel and workspace values can be set with the Claude Tag API, in beta for Claude Enterprise organizations only.